**My typed model has `comments_status` as a strict enum. If Anthropic ships a new value in the Compliance API's Security posture response, what should the fallback be?**

Fall back to `unavailable`. The field, returned by `GET /v1/compliance/organizations/{organization_id}/security_posture`, tells you how to interpret an attestation whose `comment` is `null`. The schema defines five values: `not_permitted`, `requires_organization_key`, `available`, `not_enabled` and `unavailable`. That list can grow, so an enum that throws on anything else can break your client. Map unknown strings instead, as in this Python snippet, where `posture` is the parsed JSON body:

```python
KNOWN = {"not_permitted", "requires_organization_key",
         "available", "not_enabled", "unavailable"}
status = posture["comments_status"]
if status not in KNOWN:
    status = "unavailable"
```